Sending requests on Claude API version `2026-10-21` from Go starts with a specific SDK release. The Anthropic Go SDK uses the API version that was current when its major version was released, and the first release on `2026-10-21` is 2.0.0. Its module path ends in `/v2`, so imports point to `github.com/anthropics/anthropic-sdk-go/v2`:

```go
import (
	"github.com/anthropics/anthropic-sdk-go/v2" // imported as anthropic
	"github.com/anthropics/anthropic-sdk-go/v2/option"
)
```